**I got pulled into a meeting and the connection test in the Claude Console's Connect workload wizard timed out. Do I need to start the federation setup from scratch?**

No, your work is still there. Once the wizard has created the Workload Identity Federation issuer, service account and federation rule, it waits 15 minutes for a successful token exchange, meaning your workload trading its identity provider's JWT for an Anthropic access token. You are meant to trigger one inside that window to confirm that the setup works.

Missing the window deletes nothing, and all three resources remain in place. To try again, open the federation rule's detail page, rerun the test from there, and have your workload perform an exchange.